The Claude API skill provides a command named `latency-optimize`, which a developer invokes from Claude Code as follows:

```
/claude-api latency-optimize
```

Running it measures where the developer's application waits for the Claude API. Those waits are the application's experience of latency, which is the time a model takes to process a prompt and generate an output. The measurement tells the developer which parts of the application spend time waiting on the API.